**Upload File on Google Cloud (Anthropic managed)**

Google Cloud (Anthropic managed) accepts Claude file uploads on the host `claude.googleapis.com`, at a path that ends in `/invoke/v1/files`. The project and the workspace ID are both written into that path, with the location segment set to `global`.

```bash
curl https://claude.googleapis.com/v1/projects/$ANTHROPIC_GOOGLE_CLOUD_PROJECT/locations/global/workspaces/$ANTHROPIC_GOOGLE_CLOUD_WORKSPACE_ID/invoke/v1/files \
    -H 'Content-Type: multipart/form-data' \
    -H 'anthropic-version: 2026-10-21' \
    -H "Authorization: Bearer $(gcloud auth application-default print-access-token)" \
    -F 'file=@/path/to/file'
```

For the bearer token, the command runs `gcloud auth application-default print-access-token` inline and places its output in the `Authorization` header.